**Q: An MCP interest group I'm in has gone quiet. Can it be closed, and by whom?**

Yes. In the Model Context Protocol (MCP) project, Core Maintainers or Lead Maintainers may retire an interest group that is no longer active or no longer needed. An interest group is one that identifies and discusses a problem under the leadership of Facilitators, and it is ongoing while its topic is relevant. Retiring a quiet one is something the maintainers may do, so the decision is theirs. Working groups follow different rules: they are retired through an approved proposal, on completing all planned deliverables, or after a sustained period without active work. A retired interest group's documentation is archived and its channels are marked inactive.